**Q: `DefaultConfig` versus `Configs` on the agent toolset struct in Go. What goes where?**

They work at different levels of `anthropic.BetaManagedAgentsAgentToolset20260401Params`, the struct that configures the agent toolset in Claude Managed Agents (beta). `DefaultConfig` carries the toolset's default settings, for example `PermissionPolicy`. `Configs` is a slice whose entries each address an individual tool, such as web fetch or web search.

```go
&anthropic.BetaManagedAgentsAgentToolset20260401Params{
    DefaultConfig: anthropic.BetaManagedAgentsAgentToolsetDefaultConfigParams{
        PermissionPolicy: anthropic.BetaManagedAgentsAgentToolsetDefaultConfigParamsPermissionPolicyUnion{
            OfAuto: &anthropic.BetaManagedAgentsAutoPolicyParam{},
        },
    },
    Configs: []anthropic.BetaManagedAgentsAgentToolConfigParamsUnion{
        {OfWebFetch: &anthropic.BetaManagedAgentsWebFetchToolConfigParams{Enabled: anthropic.Bool(false)}},
    },
}
```

In that snippet the auto permission policy is the toolset's default, while web fetch has its own entry that disables it. The whole value goes into the `OfAgentToolset20260401` field of a `Tools` element when you call `client.Beta.Agents.New`.